A subtitle-generation service adds a free preview that it intends to pay for itself. Paid jobs, charged to film studios, succeed. Every preview fails with 403 `linked_billing_required`.

This Claude API error means that Anthropic has limited the service's organization to billing customers through linked billing (Claude Platform OAuth, beta), so the organization can't pay for requests itself. Each request must be one that a customer pays for, in either of two ways:

- Set `bill_to: "user_profile"` in `billing_policy` and send the studio's user profile ID in the `anthropic-user-profile-id` header. Requests that send `billing_policy` need the beta header `user-profiles-billing-2026-10-01`.
- Use the studio's own access token.

The usual way to cover a refused customer, resending the request with `bill_to: "self"`, doesn't work for an organization limited in this way.